Prompt cache writes on the Claude API bill only the delta past the highest cache hit, meaning the content beyond the furthest position that was read from cache. In a steady multi-turn loop, each request should therefore read everything accumulated so far and write only what the last turn added. The written amount appears in `usage.cache_creation_input_tokens`.